**What does `iq_account:read:admin` grant?**

It is a Zoom IQ classic OAuth scope described as "View all account settings information". The description sounds broad, but the Zoom plugin's classic scopes reference in anthropics/knowledge-work-plugins associates it with one API in two versions: Get indicators settings and Get indicators settings [Deprecated]. No other account-settings calls appear in its entry. Those two indicators APIs are also listed under the general account scopes `account:read:admin` and `account:write:admin`.